**Seeing the exact URL an agent will use through a tunnel**

The final address of a tunneled Model Context Protocol (MCP) server is shown to you while you set up a Claude Managed Agents agent in the Claude Console. Get there from `platform.claude.com/sessions`: start a session, select **Create new agent** so the server list can be edited, click **MCP server** under **MCP servers**, and pick your MCP tunnel (research preview). Fill **Path** with what the upstream server expects and **Subdomain** with the name your proxy maps to it. The result appears on the **Resolves to** line.